### An invalid `policyHelper` value

If `policyHelper`, the Claude Code managed setting that names an executable for computing policy, holds an invalid value, Claude Code reports it as a dropped entry. The session then starts on the remaining managed settings and no helper runs. Invalid values include a bare path string in place of the object and a `timeoutMs` under its minimum of `1000` milliseconds. A valid form is an object:

```json
{
  "policyHelper": {
    "path": "/usr/local/bin/claude-policy"
  }
}
```